A single capital letter separates the password parameters of the two views in the Zoom Meeting SDK for Web. An embeddable Component View integration passes the meeting password under an all-lowercase name, while a full-page Client View integration capitalizes the W:

```text
Client View:    passWord
Component View: password
```

"Password spelling differs between views!" is how the warning reads in zoom-meeting-sdk-web, a skill of the partner-built Zoom plugin in anthropics/knowledge-work-plugins. The same skill counts the wrong password field among the common failure points of a Component View implementation.